The C# SDK v13, Go SDK v2 and Java SDK v3 are the Anthropic SDK major versions that use Claude API version `2026-10-21`, and in each of them a client holds exactly one credential. An API key and an authentication token now share a header. Their predecessors (C# v12, Go v1 and Java v2) behaved differently: a client that had both an API key and an authentication token sent both, each in its own header.